`anthropic::platforms` holds the cloud platform modules of the Anthropic Rust SDK, which is in beta. Each supported cloud platform has its own client. To use one, turn on that platform's Cargo feature and import its module. This example needs the `vertex` feature, enabled with `cargo add anthropic --features vertex`, and builds a client with a region and a project:

```rust
use anthropic::platforms::vertex;

#[tokio::main]
async fn main() -> anthropic::Result<()> {
    let client = vertex::ClientBuilder::from_env()
        .region("global")
        .project("my-project")
        .build()?;
    Ok(())
}
```